Curative's best practice on agent authority is to start an agent with less than you think it can handle. Gwen, the health insurer's provider-contracting agent on Claude, began with a human approval queue for any rate above its standard rate template. Curative loosened the limits in steps and for more deterministic decisions, then added a rate reviewer, a second agent that runs on Sonnet. CEO Fred Turner still approves whatever the reviewer doesn't clear.